"Send a new code" requests another sign-in code when the first one for Claude's two-step verification by text message doesn't arrive or doesn't work. If that option isn't shown, the user clicks "Use a different email" or "Start again" and signs in again. Two other checks help: confirming that the phone can receive text messages, with the sign-in screen showing the last two digits of the number texted, and following any message under the code box, such as "That code didn't match. Check it and try again."